Repairing the host is only the first half of rescuing a session stuck on a failed memory store mount in self-hosted Claude Managed Agents (beta). The worker already failed the work item, and the session is sitting `idle`. Its work has to be queued again so that a worker can claim it and retry the mount. Once the cause shown in the worker's log has been fixed on the host, trigger the requeue with a `user.interrupt` event.